`/openshell-supervisor-extract-1-0` is the name of an extractor container that NVIDIA OpenShell's gateway creates at startup. Anthropic's claude-quickstarts openshell-policy project found that on OpenShell 0.1.2, after the gateway had failed at startup a few times, a stopped container with this name was left behind. Fixing the config was then not enough: the next start failed on a conflict because the name was already in use, and someone had to delete the container by hand. The project's expectation was that the extractor be removed on failure, or reused or replaced on the next start.